**I've shipped Zoom integrations before, and I assumed the macOS Meeting SDK's API was limited to meeting, audio, video and share controls, with nothing for AI features or raw data. Is that right?**

No, it reaches further than that, according to the macOS Reference Map in the partner-built Zoom plugin for Claude (anthropics/knowledge-work-plugins repository). The map names four notable API surface areas in the Zoom Meeting SDK for macOS.

The first is the ZoomSDK service/controller interfaces. The second is the set of modules you have in mind, which covers meeting, audio, video and share, along with webinar and breakout. A third area holds the interfaces related to AI companion, smart summary and avatars. The fourth consists of the raw data helper/delegate interfaces. AI features and raw data are therefore both on the map's list.